Lucía, a product manager at a food delivery startup, has to answer a question about repeat orders but has never queried the orders tables herself. The documentation tells her what the columns are, yet she wants to see how experienced colleagues really use them. DataHub's MCP server, part of the DataHub plugin in the Claude marketplace, surfaces real SQL queries to show how data is actually used, according to DataHub's listing. SQL is the language used to query database tables. The server's SQL-related tools include these two:

```
get_dataset_queries
draft_sql_for_tables
```

Seeing real queries gives Lucía evidence of working practice rather than a description alone. She gets access by adding the DataHub plugin to Claude from its listing on claude.com.